Monta API is the name of the connector included in the Monta plugin for Claude, a marketplace plugin for operating EV charging infrastructure. The connector connects to `partner-api-mcp.monta.app`. The plugin's listing describes its role as connecting Claude to Monta's hosted MCP server, and the Monta API connector appears first among the items it includes.